**Charts and images in Google Slides with Claude for Google Workspace**

In Google Slides, the beta Claude for Google Workspace sidebar inserts the charts it creates as images, not as linked Sheets charts. They do not update when the numbers change, so ask Claude to regenerate them. Claude cannot refresh a linked chart that already exists in the deck; after changing the source sheet, click "Update" on the chart yourself. Inserting an image from a web address requires your approval each time.